Skills and plugins are two ways to share a pipeline in Claude Science. A skill is a saved pipeline that lets everyone in a lab run the same steps on their own data. A plugin bundles several skills together with the connectors they use. Sharing either one with teammates requires a Team or Enterprise plan.